**Can I read more than the snippets in a finding?**

*The risk detection finding for my self-hosted Claude Managed Agents agent only shows bits of the transcript. I assumed that's all I can get from there, but I want the context before I decide whether the flag is fair.*

The excerpts aren't the limit: the full session is reachable from the finding itself. With the finding expanded, look at **From the transcript**, the part that shows the evidence. Open one of the excerpts and click **Open session**. That lets you read the whole session, including what came before and after the excerpt.

If the context shows that the flag was a mistake, you can dismiss the session, though a dismissal can't be undone. Otherwise, move on to the recommendation under **What to do**.